**Showing Claude valid input formats in a tool schema**

A value such as `"London,UK"` shows Claude what a valid location looks like. Specific format examples of this kind are one mark of a well-described tool schema for Claude on Amazon Bedrock. In one model schema, they accompany a required `"location"` string inside `inputSchema`, the part that specifies arguments. The same schema's description covers the tool's function, the occasions for using it and the returned data, namely temperature, conditions and humidity. That schema is the `toolSpec` for `get_weather`.